**Pushing before `claude rm` in Claude Code**

`claude rm <id>` refuses to delete a Claude Code background session whose worktree contains commits it can't confirm are saved elsewhere. The route that preserves the work is to push those commits. Once the push has placed them on a remote-tracking branch, for example `origin/claude/fix-login`, repeat the deletion:

```bash
claude rm 7c5dcf5d
```